**Counting runs: the arithmetic behind staged latency testing on the Claude API**

Consider an illustrative Claude API workload with three candidate models, three effort levels and two thinking settings. Each choice of one model, one effort level and one thinking setting is a *configuration*, so there are 3 × 3 × 2 = 18. Suppose six other changes can each be on or off, which allows 2⁶ = 64 on/off patterns. Testing every configuration under every pattern means 18 × 64 = 1,152 setups, each run over the eval's tasks, before caching is even considered. A full cross of levers like this is unaffordable on any real eval.

The measured search avoids it by proceeding in stages, one workload at a time. Groundwork comes before any candidate is compared: the plan is agreed, the baseline (the current setup) is run, five decision rules are written down, and the plan is priced with the final re-run's cost held back.

Testing then follows a fixed sequence. Caching is measured first. Model, effort and thinking are swept together next, which in the example covers the 18 configurations. Each of the six other changes is then measured once. Last come *combinations*, sets of those changes switched on together, and these are tried only on the best configurations from the sweep.

Some of the 18 use a larger Claude model or a higher effort level. Both count as paid levers, yet neither can be priced per task in advance, because that cost appears only after a run. The sweep therefore includes them in its quick first pass and judges them on the cost per task that the pass measures.